Priya runs a small online shop for used camera gear and has been opening every product shot in a photo editor to make it smaller before her Python script sends it to Claude for a description. She wants the script to do that step itself.

Pillow, the Python imaging library, handles it in two lines. Shrinking pays off because the Claude API tokenizes images by pixel area, so fewer pixels mean fewer input tokens.

```python
from PIL import Image

photo = Image.open("assets/damage_photo.jpg")
thumb = photo.copy()
thumb.thumbnail((1280, 720))
```

The `thumbnail` call runs on a copy, and `thumb` is the image she then sends. In the Claude Cookbook guide "Cost Optimization on the Claude API" (August 9, 2026), this code turned a 2048x1536 photo into 960x720. Priya should still pick the minimum resolution her task needs, with 1280×720 serving as a safe default.